**Q: If I just want my leads scored and don't care about scheduling, I should still ask for the call list, right?**

A: No. In Anthropic's Small Business plugin, an owner who wants leads scored or ranked with no calendar blocks is routed straight to the `lead-triage` skill, which does the scoring. The `call-list` skill is for preparing to make calls: it runs `lead-triage` and then adds talking points, calendar blocks and follow-up drafts. Four phrases are listed as triggers for `call-list`: "call list," "who am I calling today," "top five to call today," and "block time for calls." When a ranking is all you need, `lead-triage` is the skill that handles the request directly.